**Q: How does Claude pick the lanes for a claude-tag-oncall time chart?**

A lane is one layer's timeline, and choosing lanes comes first. The charts reference in Anthropic's claude-tag-oncall plugin has Claude split the subject into the layer roles it actually has, outermost first: caller, scheduler or control plane, worker, child tasks, deliberate waits and retries, and external dependencies. Each lane is named in the subject's own vocabulary. Roles the subject lacks are dropped, so an empty lane is never drawn. Each lane's timeline is built from that layer's own primary source, and Claude says which sources it used. Adjacent lanes are then cross-checked, because an outer interval must bracket the inner work it caused.